**Q: Quick check from memory: the sample config for `ZoomSDKProvider` has a token, a domain and two logging options. Have I got that right?**

You have. In the React Native setup guide from the partner-built Zoom plugin's Meeting SDK skill (GitHub repository anthropics/knowledge-work-plugins), the example `config` object passed to `ZoomSDKProvider`, the component from `@zoom/meetingsdk-react-native` that wraps the app, has four fields:

```tsx
config={{
  jwtToken: '<MEETING_SDK_JWT>',
  domain: 'zoom.us',
  enableLog: true,
  logSize: 5,
}}
```

`jwtToken` holds the Meeting SDK JWT, which the example shows only as a placeholder. `domain` is set to `'zoom.us'`. The two logging fields are `enableLog`, set to `true`, and `logSize`, set to `5`.